Producing a signed token for the Zoom Video SDK UI Toolkit on the server starts, in the Next.js example from the Zoom plugin's `ui-toolkit/web` skill, with two environment variables: one for the key and one for the secret. The header is `{ alg: 'HS256', typ: 'JWT' }`. Header and payload are each passed through `JSON.stringify`, signed with HS256 using the secret, and the result goes back as JSON under `signature`. The library doing the signing is `jsrsasign`, through its `KJUR.jws.JWS.sign` method.

```typescript
const ZOOM_VIDEO_SDK_KEY = process.env.ZOOM_VIDEO_SDK_KEY;
const ZOOM_VIDEO_SDK_SECRET = process.env.ZOOM_VIDEO_SDK_SECRET;

const signature = KJUR.jws.JWS.sign(
  'HS256',
  JSON.stringify(oHeader),
  JSON.stringify(oPayload),
  ZOOM_VIDEO_SDK_SECRET
);

return NextResponse.json({ signature });
```